"Duration means minutes" and "skip the editor notes" are two of the reminders cluttering the prompt of a podcast directory built in Java. The developer would prefer that such guidance live beside the fields it describes.

For structured outputs, the Claude Java SDK reads four Jackson Databind annotations from `com.fasterxml.jackson.annotation` while deriving the JSON schema from a class. `@JsonClassDescription` describes a class, and `@JsonPropertyDescription` describes a field or getter. `@JsonIgnore` excludes a `public` field or getter, while `@JsonProperty` includes a non-`public` one.

```java
@JsonClassDescription("One podcast episode")
static class Episode {
    @JsonPropertyDescription("Length in minutes")
    public int duration;

    @JsonIgnore
    public String editorNotes;

    @JsonProperty
    private String host;
}
```

The resulting schema carries both descriptions, leaves out `editorNotes` and includes `host`.